**`source`, `repo`, and `url` in a marketplace entry**

`source` is required in every Claude Desktop on 3P plugin marketplace entry and says where the catalog is hosted. `"github"` pairs with `repo`, written as `owner/name`. `"git"` covers another git host, and `"url"` covers a marketplace served over HTTPS. The `url` field carries either the HTTPS clone URL or the address of `marketplace.json`. It must not include credentials, a query string, or a `user@` before the host name.

```json
{ "source": "github", "repo": "acme-corp/claude-plugins" }
```